`default_installation_preference` supplies the fallback for plugins in an organization marketplace in the Claude Enterprise Plugins API. Any plugin there without its own setting uses this value as its organization-wide installation setting. With `"default_installation_preference": "available"`, for example, such plugins are `available` across the organization. If the default was never set, the field reads `not_available`. On a member's personal marketplace, the field is `null`.